**I'm worried that our Claude Code self-hosted orchestrator's secret will quietly expire one weekend. Can I see the date coming, and what breaks if we miss it?**

Watch `claude_code_self_hosted_orchestrator_environment_secret_expiration_timestamp_seconds`. It reports the Unix time at which the orchestrator's environment secret expires, and it requires Claude Code v2.1.346 or later.

Missing the date stops the process. Anthropic refuses the orchestrator's polls and the orchestrator exits. Since the orchestrator is the optional autoscaling component that starts runners as sessions queue in a self-hosted environment (public beta on Team and Enterprise plans), you want it to stay up. Put a new secret in the file named by its `--environment-secret-file` flag before the timestamp arrives. Version v2.1.347 or later picks it up without a restart. Restart an earlier version, or one that reads the secret from a variable or a Kubernetes `subPath` mount.